The tool use overview for the Claude API, `https://platform.claude.com/docs/en/agents-and-tools/tool-use/overview.md`, covers the schema for defining tools, the `tool_choice` options and the handling of tool results. Async tools have seven pages of their own in the same folder: `async-tools.md`, `make-tool-calls-async.md`, `async-tool-loop.md`, `handle-async-tool-output-safely.md`, `manage-async-tool-calls.md`, `async-tools-with-other-features.md` and `async-tool-errors.md`.